**Replacing a hand-kept change log**

Rafael's infrastructure team keeps a wiki page where engineers note each edit to the settings that let deployment bots sign in to Anthropic. The page is weeks out of date.

The Claude API's compliance activities feed records those edits. The settings are OIDC federation rules, which let tokens from an external identity provider authenticate, and an update to one is logged as `platform_federation_rule_updated`:

```
GET /v1/compliance/activities?activity_types[]=platform_federation_rule_updated
```

`federation_rule_id` identifies the updated rule. The optional `updates` array holds entries with `type`, `current_value` and `previous_value`, where `type` names the field that changed: `applies_to_all_workspaces`, `attributes`, `description`, `match_audience`, `match_claims`, `match_condition`, `match_subject_prefix`, `name`, `oauth_scope`, `target_id`, `target_lookup_attr`, `target_type`, `token_lifetime_seconds`, `unspecified` or `workspace_id`.

Rafael can generate the wiki page from these entries, one line per change. Both values are strings, so an `oauth_scope` entry shows the scopes before and after the edit.